**Seeing `iTerm.app` and `tmux` in a Claude Code analytics export. What's that column, and can I hard-code its values?**

That's `terminal_type`, the Claude Code Analytics API dimension recording the terminal or environment in which Claude Code was used. Values such as `vscode`, `iTerm.app` and `tmux` are examples rather than a complete list, so store the field as a string instead of a fixed enum. In a record it appears at the top level, next to the other dimensions:

```json
"terminal_type": "vscode"
```

Because each record covers one combination of dimension values, a developer who worked in both `vscode` and `tmux` on one day has separate records for them, and you add those records together for that person's daily totals.